# Pairing session: calling the Claude API without an SDK

Lena and Marcus were writing a small HTTP client for the Claude API's Messages endpoint, authenticated with a Developer API key from the Claude Console.

**Marcus:** I found two header styles in the cURL samples, so I set both `x-api-key` and `Authorization`, to be safe.

**Lena:** Remove one. The API takes the key in either header, but a request is supposed to send only one. `x-api-key` is the legacy option. The other is `Authorization` with the key after `Bearer`, like this:

```http
POST /v1/messages
Authorization: Bearer YOUR_API_KEY
anthropic-version: 2026-10-21
content-type: application/json
```

**Marcus:** The sample I copied has `Authorization: Bearer $(ant auth print-credentials --access-token)`. Where does my key go?

**Lena:** That sample was written for CLI sign-in. Set `ANTHROPIC_API_KEY` to your key and change the header to `Authorization: Bearer $ANTHROPIC_API_KEY`. The cURL samples that send `x-api-key` already read that variable, as do the SDK and CLI samples.

**Marcus:** So those run untouched?

**Lena:** They do with a key scoped to one workspace. Under a key scoped to the organization, every Claude API sample also has to name a workspace, which is what the `anthropic-workspace-id` header is for.

**Marcus:** Last question. We planned to call this from the web page's own script.

**Lena:** Not with the key in it. Client-side code is one of three places a key must stay out of, along with source control and prompts. Store it in a secrets manager, and put it on a rotation schedule.